**Archiving versus deleting an environment from Go**

Archiving an environment and deleting it are separate operations, with different Claude API requests and different Go return types. A POST to /v1/environments/{environment_id}/archive archives it and gives back `*anthropic.BetaEnvironment`. A DELETE to /v1/environments/{environment_id} deletes it and gives back `*anthropic.BetaEnvironmentDeleteResponse`. The Anthropic Go SDK exposes the first as `client.Beta.Environments.Archive` and the second as `client.Beta.Environments.Delete`, both in the beta namespace.

```go
// archiveBody is an anthropic.BetaEnvironmentArchiveParams
env, err := client.Beta.Environments.Archive(ctx, environmentID, archiveBody)

// deleteBody is an anthropic.BetaEnvironmentDeleteParams
deleted, err := client.Beta.Environments.Delete(ctx, environmentID, deleteBody)
```